**Q: Our ERP exports sales order lines with negative quantities. What does claude-for-manufacturing do with those when it consolidates the data?**

The plugin's consolidated dataset contract, which describes the working file that the `data-consolidate` skill produces, defines `qty` on `sales_orders` and fulfilment rows as a positive quantity. When a system signs those lines negative, the value is read as its absolute value and the row is flagged `sign_convention`, one of the named integrity checks recorded in the `integrity_flags` column.

The original figure is preserved. The `qty_verbatim` column keeps the quantity exactly as the originating system signed it wherever `sign_convention` changed it, so a line exported as -50 would carry 50 in `qty` and -50 in `qty_verbatim`.